Before approving a deployment, the infrastructure lead at a cinema chain asks two things about the seat-map lookup that an agent will call. What else on the network could that function touch? And does the company's Claude API key have to live on that machine?

Serving the lookup as a custom tool (a tool your own code runs) from a self-hosted sandbox worker in Claude Managed Agents (beta) answers both. The worker runs inside the sandbox, so the tool reaches the internal services, credentials and network egress configured for that sandbox, and nothing more. Results are posted under the environment key, which authorizes sending custom tool results, so the Claude API key stays off the worker host.

One platform differs: on Claude Models on Google Cloud (Anthropic managed), you write your own worker, and it uses Google Cloud credentials instead of the environment key.